The routing function in an event-ticketing assistant ends with a single `else` branch that catches everything left over: venues on a different arrangement, venues on none, and the vendor's own internal experiments. That branch hides three destinations.

For a platform that offers Enterprise Frontier Safeguards (EFS) on Claude Platform, traffic outside EFS splits as follows:

| Request is for | Route |
| --- | --- |
| A venue that gets zero data retention (ZDR) instead of EFS | The workspace for ZDR traffic |
| A venue with neither EFS nor ZDR | The workspace without EFS |
| The vendor itself | Its internal organization |

The last row differs in one more way. The vendor's own requests carry no user profile ID, so the `anthropic-user-profile-id` header that identifies a customer is left off those calls.